**Why a Project knowledge-base search returns five hits**

A search of the knowledge base in the claude.ai Project attached to a session returns at most five hits when no cap is given, because `5` is the default for the `n` field. Supplying a different number in `n` changes that ceiling. The search text itself goes in `query`. Both fields belong to the `project_search` method of the TypeScript Agent SDK's `Projects` tool.

```json
{ "method": "project_search", "query": "pricing notes" }
```